**Getting a product's connector and its skills together**

To get both Claude's connection to a product you use and the skills that rely on that connection, check whether a package exists for the product. Where it does, it's a plugin, and it contains the product's connector along with those skills. Once you have added it to Claude, go to the plugin's page to sign in to the connector.